**We audited our service and it meets all three append-only habits. Can I close the prefix check ticket?**

Confirm two more things first. The habits are returning assistant turns unchanged (empty thinking blocks included), building `system` and `tools` once per conversation, and adding updates only at the end. On Claude models with preserved thinking, such as Claude Mythos 5.2, they let you skip further changes only under these conditions:

- Nothing rewrites your requests on the way to the model.
- If you use the MCP connector, your code pins each server's tool list.

Both matter because the prefix check compares the `system`, `tools`, and earlier messages that precede each returned thinking block. A change to that content makes the thinking after it invalid, even when your own code didn't make the change.